**Q: Yesterday my plugin and its dependency both loaded fine in Claude Code using `--plugin-dir`. Today I'm told the dependency is "not installed". I assumed loading it once meant it stuck around?**

Loading a local copy with `--plugin-dir` isn't the same as installing it from its marketplace. If you start a Claude Code session without the dependency's `--plugin-dir` flag, and the dependency was never installed from its marketplace, the plugin that needs it stops loading, and the error reports the dependency as not installed.

There are two fixes. One is to pass the dependency's flag again when you launch:

```bash
claude --plugin-dir ./my-dependency --plugin-dir ./my-plugin
```

The other is to install the dependency from its marketplace, after which your plugin no longer relies on the local copy being present.